WG Members, the sustained contributors of a Model Context Protocol (MCP) Working Group, have two standing responsibilities under SEP-2149 (Final, created 2025-01-15). They continue contributing in good faith, and they maintain their name, organization and Discord name in the group's member list. A WG Member who does not participate for 3 consecutive months is moved to emeritus status. That move is reversible, since the person may return by demonstrating renewed participation.